Adding meeting chat to a C++ app on Windows with the Zoom Meeting SDK requires two include lines. According to the Windows chat example of the Zoom plugin for Claude, one header is included by its bare file name and the other through the `meeting_service_components` folder. They are `meeting_service_interface.h` and `meeting_chat_interface.h`:

```cpp
#include <meeting_service_interface.h>
#include <meeting_service_components/meeting_chat_interface.h>
```